`browser_toolset_20260801` is the toolset entry that turns on the browser use tool, which lets Claude navigate, read, and interact with webpages in a browser your application runs. On Amazon Bedrock (bedrock-runtime), Messages API requests can use it with these models: Claude Fable 5.2, Claude Fable 5.1, and Claude Fable 5; Claude Mythos 5.2 and Claude Mythos 5.1; Claude Opus 5.6, Claude Opus 5.5, Claude Opus 5, and Claude Opus 4.8; Claude Sonnet 5.6, Claude Sonnet 5.5, and Claude Sonnet 5; and Claude Haiku 5.5. Its status there is Available.